An architect opens Claude Desktop on 3P (third-party) one morning and finds a different model selected than the one he chose last month. A colleague who works in Code sees no change in her project folder.

Their administrator had put another model first in `inferenceModels`, the picker's model list, while `alwaysStartWithDefaultModel` (since version 2.110.0) was off. With that key off, users keep their last choice until another model becomes the first entry. That model replaces their picks the next time they open Claude, and they can pick again, which is all the architect has to do.

Some picks stay:

- If the new first model is of the earlier one's family, such as a newer Claude Sonnet, picks of other families stay.
- In Code, a folder keeps the model last picked there, which explains the colleague's case.
- A pick can also stay if the two names differ in more than the model, such as in `eu.`.